**I'm new to Inference hooks and writing a sensitivity label rule. What field do I look at, and which cases must I handle?**

With beta file checks on in Claude Enterprise Inference hooks, your AI security server gets a file frame for each covered upload. Read `file.sensitivity_labels.type`, which reports the result of Anthropic's attempt to read Microsoft Purview labels. It has four answers:

- `found`: the `labels` list holds what Anthropic found.
- `unreadable`: the file can hold a label, but none could be read.
- `not_applicable`: labels aren't read from this kind of file.
- `not_checked`: the read was not done or did not finish.

How each answer maps to allow or deny is your own policy, but the rule has to state a decision for both `not_checked` and `unreadable`. If a value arrives that your code doesn't recognize, handle it as `not_checked`.